**Q: We talk about "plays" all the time. In the Common Room roi-attribution skill, is a play really just a segment?**

Yes, the skill treats a play as a segment. It finds one by calling `list_objects` (the `commonroom_list_objects` tool) with objectType `Segment` and a `stringFilter` on `segmentName` using `like`.

The skill warns that near-duplicate segment names are common, so a name search may turn up several close matches. It tells Claude to handle that in one of two ways: ask you which segment you mean, or state which one it used.